**Getting a fresh review before committing in Claude Code**

The main agent in a Claude Code session might carry bias from that session, so a review benefits from an agent that views the codebase afresh. Two checks belong before a commit. The first is the user's own testing of the changes. The second is a review by an agent free of the main agent's session bias, which in Claude Code means running a subagent code reviewer.